**One block, nothing else: answering tab calls**

A successful tab operation in Claude's browser use tool (`browser_toolset_20260801`) is reported purely as tab state. Your application leaves out text and images and sends a single content block listing the open tabs, from which the API renders what Claude reads. That block's type is `browser_state`. The rule covers `new_tab`, `list_tabs`, `switch_tab` and `close_tab` alike, although their inputs differ: opening and listing arrive with no parameters, while closing always names a `tab_id`.